**Questions and answers: network trouble versus a rejected login in Claude Code Remote Control**

*Does Remote Control drop the moment the login service is unreachable?*
Not in Claude Code v2.1.238 or later. A Remote Control connection runs on a short-lived credential, and while that credential is valid, Claude Code keeps the connection up and retries the refresh of your saved claude.ai login. This covers any refresh that gets no answer: an unreachable login service, a timed-out request, or a service failure that doesn't reject the login.

*How long do the retries last?*
They last until the connection's current credential expires. If the login service still isn't answering then, Claude Code stops Remote Control and reports `OAuth token refresh failed`.

*What does an actual rejection look like?*
The `Remote Control disconnected` line names `Claude.ai login expired` or `Claude.ai login was rejected`. Both tell you that claude.ai has stopped accepting your saved login token, which either expired or was revoked.

*Why doesn't a colleague on an older build see those phrases?*
Both messages were added in v2.1.225, together with `OAuth token unavailable`. Other text changed slightly earlier. Before v2.1.224, `OAuth token refresh failed — run /login to re-authenticate` read `OAuth token refresh failed — re-authenticate, then re-enable Remote Control`, and `JWT refresh failed: no OAuth token — run /login` read `no OAuth token available for recovery (code <N>)`.

*What restores the connection?*
Sign in with `/login`, then reconnect with `/remote-control`. The second command is unnecessary when the message ends in `run /login to restore Remote Control`, since Claude Code then reconnects after sign-in.